Sometimes a content scan never examines what a plugin's files say, because it refused or could not process the archive. Scanning again does not help, so the files must be edited and stored as a new version. Look for very repetitive content, and for two paths that are identical apart from trailing dots and spaces, letter case, or Unicode normalization; in that second case, give one file another name. The Claude Plugins API reports this situation as `scan_invalid_archive`, hyphenated under the `ce-plugins-2026-09-01` beta.